No prompt variant of a spreadsheet-formula helper on the Claude API has ever passed the test about prorated subscription refunds. Its developer has labeled that test "very hard" and spent two days tuning prompts against it.

A 0% pass rate across all variants is more often a broken case than a hard one. Each eval case should ship with at least one gold answer, meaning a reference solution, that actually passes the grader, the component that decides pass or fail.

The spot-check is quick: hand the case's own reference answer to the grader as though the model had produced it. If the grader rejects the reference, the case or the grader needs repair before any more prompt tuning. If the case has no reference at all, the developer writes one and confirms that it passes.